Penalties, token biases, log probabilities, and a fixed seed cannot be controlled when Claude is called from an OpenAI SDK. Anthropic's OpenAI SDK compatibility layer disregards the fields behind them: `presence_penalty`, `frequency_penalty`, `logit_bias`, `logprobs`, `top_logprobs`, and `seed`. The same treatment applies to `audio`, `modalities`, `prediction`, `metadata`, `store`, `user`, `service_tier`, and `reasoning_effort`.